Giving every niche word its own ID would force a language model such as Claude to learn a huge vocabulary. The alternative is to build rarer words from smaller parts, so that "tokenizer" is represented as " token" followed by "izer" instead of needing a dedicated entry. Fewer specialized words then have to be stored in the vocabulary. Tokenizers that split text this way are subword tokenizers.